`sc-competing-url-treatment` is one of the skills in Search Console Skills, the plugin that Automations.app lists in the Claude marketplace. As described there, it evaluates evidence about overlapping URLs and designs an editorial treatment decision that is reversible. Two conditions are part of the description: the skill does not assume cannibalization, meaning a site's pages competing against one another, and it does not automatically consolidate pages.